# Questions and answers on Chartography and the Claude zoom tool

**What is Chartography?**
It is a public benchmark from Surge AI made of 100 chart-reading questions over dense, real-world charts. The Claude Cookbook used it to evaluate its zoom tool, which returns magnified crops of image regions that Claude asks to see.

**What did the evaluation find?**
On 2026-07-18, `claude-fable-5` scored 29% without the tool and 73% with it, a rise of 44 points. `claude-sonnet-5` moved from 13% to 44%, a rise of 31 points.

**How were those scores obtained?**
Each question was asked once with the tool and once without it for each model, in a single pass on the public Claude API. The answers were free-form, and a model judge graded them.

**Was prompt caching used when cost was measured?**
It was used only for the zoom runs. A no-tool run is a one-shot request, to which caching does not apply, so those calls were uncached. The wrap-up call of the zoom loop also misses the cache, which means that an optimized client would cost slightly less than the measured zoom runs did.

**Can the dataset be used to train a model?**
No. Chartography is a held-out evaluation set, and its dataset card ships a canary string for exactly that purpose.

**Who owns the material?**
The prompts, golden answers and metadata are © Surge AI, licensed under CC BY 4.0. Chart images that were sourced from the web stay the property of their original rights holders.